Before entering information that identifies a student, a teacher with an individual account needs authorization from their school or district to make that call. Without it, the information should be left out. The rule exists because the decision about whether and how such information may be used rests with school or district policy, and Anthropic does not make it. This holds even though Claude for Teachers offers a FERPA-configured setting for processing student data.